**Briefing: Claude Frontier Academy**

**What it is.** Claude Frontier Academy is an Anthropic program in which organizations put forward their strongest people to build deep, hands-on skills with Claude, Anthropic's AI model. Its first program is the Frontier Deployed Engineer (FDE) Residency.

**Scale.** The initial investment is $100M, and it begins with the FDE Residency. Anthropic's stated target is 10,000 Frontier Deployed Engineers by the end of 2027. Additional programs are to be announced in 2027.

**Design.** Anthropic describes five features of the Academy's programs:

- Entry is by nomination only, and the bar is high for every program.
- Anthropic practitioners design the programs.
- The training is grounded in real work.
- Cohorts are small and include peers from other leading organizations.
- The training leads to an Anthropic credential, which Anthropic says proves capability.

**Who it serves.** Enterprise customers and partners come first. Anthropic says the Academy will grow to serve more roles over time.

**Current availability.** The FDE Residency is in early access with a select group of customers and partners, and Anthropic expects to expand it to meet demand. Until then, an organization can register its interest. A customer does so with its Anthropic account team, while a partner goes to its partner manager.